The expression `stream.try_next().await?` is the condition of the event loop in the Claude API Rust SDK. Each call yields `Some(event)` when there is another stream event, so a `while let` pattern keeps running until the events are exhausted. The `?` operator passes any error up to the caller.

```rust
let mut stream = client.messages().create_stream(params).accumulate().await?;
while let Some(event) = stream.try_next().await? {
    if let Some(text) = event.text_delta() {
        print!("{text}");
    }
}
```

The stream variable is declared with `let mut`. An API error in the middle of the stream is `anthropic::StreamError::Event`.